**Q: I'm starting a project on how genetic variants relate to disease, including cancer. What would Claude be able to draw on if I add ToolUniverse?**

The ToolUniverse desktop extension in the Claude Desktop App includes several genomic and health data sources that suit this project. ClinVar records relationships between genetic variation and disease, and the GWAS Catalog collects genome-wide association studies. OMIM, short for Online Mendelian Inheritance in Man, is included as well. For the cancer side, TCGA provides cancer genomics data. If you need tissue-specific gene expression, GTEx is the source to use. ToolUniverse only integrates these third-party resources and bears no responsibility for their accuracy, completeness, or continued availability.